The top-level `cache_control` field, set on each request of a Claude API message thread (beta, header `message-threads-2026-08-12`), asks for prompt caching on every turn. In Python it's passed to `client.beta.messages.create` like this:

```python
cache_control={"type": "ephemeral"},
```

Asking doesn't guarantee a cache entry right away. Caching begins only once the full conversation, counted together with `system` and `tools`, reaches the minimum cacheable length. Below that length nothing is cached, even though the field is present.